**I'm new to all this. I know MagicSchool uses Claude for students, but do its own engineers use Anthropic's tools to write software too?**

They do. Beyond the student safety work, the engineering team at MagicSchool, a K-12 AI platform, has been adopting Claude Code. Chris Rohlfs, the company's Staff Data Scientist for AI Trust, Safety, and Quality, called Claude Code an integral part of MagicSchool's AI Assisted Coding initiative. He said the company is focusing on infrastructure that enables and amplifies Claude Code in its development process, and he named four kinds of things that it is creating for that purpose: agents, rule sets, skills and plugins.